**Retries and resumes on the bill**

A resuming request that never returns should be sent again with the same resumption token, and if the Claude API serves that retry, it is billed. One turn may therefore account for several requests: the one that began it, the ones that resumed it, and any repeats. A turn and a request are not the same unit once turns can be resumed. How the requests of such a turn are charged is set by the pricing of Resumable Messages, the beta feature enabled with the header `resumption-2026-10-08`.